**How to start a review prep with the pre-meeting skill**

The `pre-meeting` skill in Anthropic's Claude for Financial Advisors plugin produces a prep document for a client review, with an agenda, talking points and action items, meant to be readable in 10 minutes so that the advisor enters the meeting confident. These steps get it started.

1. **Use a trigger phrase.** The skill responds to "pre meeting", "/pre-meeting", "prep for [client]", "quarterly review prep", "get me ready for my meeting with [client]" or "client meeting tomorrow".

2. **Identify the client.** Give a household name, an email address, or both.

3. **State the timeframe.** The review may be quarterly, annual or ad hoc. The client and the timeframe are both required inputs. When either one is missing, the skill tells Claude to ask for both before doing anything else. An advisor who has no preference on timeframe gets quarterly by default.

4. **Name the subject at the level you mean.** A whole household and a single account are both valid subjects, and the skill instructs Claude to take the advisor's grain literally. "The Harrington IRA" means that one account, while "the Harringtons" means the household. Claude is told not to silently widen a named account to its household or narrow a household down to one account.

5. **Add optional details if you have them.** The meeting date and time, and anything specific you want covered, are optional. The skill has Claude ask about them only when they are ambiguous.

A request such as "get me ready for my meeting with the Harringtons, annual review" supplies a trigger, a household and a timeframe in one line.